**Q: We add a "running on fallback model" banner to `system` when we downgrade from Claude Fable 5.1. The fallback turn shows only a model drop, then the next Fable 5.1 turn breaks. Why the delay?**

The banner persisted past the switch. Claude Fable 5.1 received thinking blocks produced under the old text together with the new `system`, which fails the Claude API's prefix check that earlier content is unchanged. On a downgrade, the older model cannot read those blocks, so they are never prefix-checked and its turn reports only the model drop. The break appears on the first Fable 5.1 turn afterward as `system_rerendered`, or as `tool_set_changed` or `tool_schema_changed` if the tool list was re-rendered. A prompt that depends on which model answered last does the same. Send such notices as an appended `role: "system"` message.